**Introspection says `active` is false for tokens I know are good. There's no error anywhere. What's wrong?**

Check your MCP server's own permissions at the authorization server. To call a token introspection endpoint (RFC 7662), a Model Context Protocol (MCP) server needs its own credentials at the authorization server, and those credentials need permission to introspect the tokens that were issued for that MCP server.

A missing permission can be hard to spot, because the authorization server might not return an error. It might report valid tokens as inactive instead, which matches what you're seeing. Since an MCP server must reject a token whose `active` field isn't `true`, good tokens then get turned away. Grant your server's credentials the introspection permission and test again.